Enforcing a format, avoiding preambles and preventing unwanted refusals each have their own method on Claude Sonnet 5.6. Structured outputs handle format, and a classification task can use tools with enum fields instead. A system prompt asking for a direct answer deals with preambles. Clear user-message instructions usually take care of refusals. Together these methods replace uses of prefill, the practice of ending `messages` with an assistant turn, which the Claude API rejects for Claude Sonnet 5.6 with a 400 error.